**Monitoring runbook: classifying slow runs in programmatic tool calling**

*Scope.* This runbook covers a Claude API service that uses programmatic tool calling, where Python code inside Claude's code execution sandbox calls the other tools in the request. Two different time signals can appear, and the dashboard counts them separately.

| | Cell overrun | Tool call overrun |
|---|---|---|
| What ran too long | One Python cell | The whole code execution tool call |
| Limit | 90 seconds, wall clock | The maximum execution time |
| How it is reported | Normal result, non-zero `return_code`, `detection_timeout` status message in the output | Error code `execution_time_exceeded` from the API |

*Step 1: look for an error code.* If the API returned `execution_time_exceeded`, file the event as a tool call overrun.

*Step 2: inspect normal results too.* A cell that passes 90 seconds does not produce that error code. It arrives as a regular code execution result, so a monitor that watches only error codes will miss it. Flag results whose `return_code` is not zero and whose output includes `detection_timeout`.

*Step 3: check the tool version when cell overruns are frequent.* `code_execution_20260521` runs on the same runtime as `code_execution_20260120`, but its tool description states the 90-second limit, which lets Claude budget long cells.

*Step 4: verify the model when sandbox code never calls other tools.* The top-level `capabilities.code_execution` value in the Models API reports whether code in the tool can call the request's other tools. It is not the check for whether the model accepts the tool at all.